**Keeping access after a customer's token lapses**

Each access token that a customer connection yields in Linked billing (beta on Claude Platform) is gone within 1 hour. A back end whose billing relies solely on the operator service account's own credential can keep **Offline access** switched off. One that bills with customers' tokens needs a way to obtain new ones without returning to the customer each time, and the credential that does this is the refresh token.